**Agent SDK v0.2.98 (TypeScript) and v0.1.58 (Python) as minimums**

Before trying to share a cached `claude_code` preset system prompt across users and machines, check the installed Claude Agent SDK package. A TypeScript project needs at least v0.2.98 of `@anthropic-ai/claude-agent-sdk`, and a Python project needs at least v0.1.58 of `claude-agent-sdk`. These are the minimum versions for the preset option that shifts per-user context into the first user message, called `excludeDynamicSections` in TypeScript and `exclude_dynamic_sections` in Python.